**Advisor call with no result in the response. Bug?**

*My parser pairs every advisor `server_tool_use` with an `advisor_tool_result`. Today it crashed because the result was missing, and `stop_reason` was `"pause_turn"`.*

That's expected behavior. With the advisor tool in the Claude Messages API (beta), the executor model requests advice through a `server_tool_use` block, and the advisor model's answer normally follows as an `advisor_tool_result`. A response can stop with `stop_reason: "pause_turn"` before the advisor has run, though. The call is then pending, so you get the `server_tool_use` block alone.

Update your parser to read an unmatched block in a paused response as a pending call rather than a failure. Actual advisor failures look different: they do include an `advisor_tool_result` block, whose content has the type `advisor_tool_result_error`.